A travel-booking agent written for Claude Opus 4.8 shows the user whatever is in `content[0].text`. After the move to Claude Fable 5.2 (`claude-fable-5-2`), that line sometimes finds no reply, because the first item in the response is no longer the answer.

Claude Fable 5.2 Messages API responses can carry `thinking` blocks, which come from the model's adaptive thinking, ahead of the `text` blocks. Position is therefore unreliable. The code should go through the content blocks and select them by `type`, taking the `text` blocks for the reply.

Choosing what to display is separate from choosing what to send back. When the agent calls its flight-search tool and returns the results, the `thinking` blocks from Claude Fable 5.2 must go back unchanged together with those tool results. That includes empty `thinking` blocks, so a cleanup step that strips blank blocks from the tool-use loop has to leave them alone.